Task 4 (Chart Generation) is the charting stage of the initiating-coverage skill, part of the equity-research plugin in Anthropic's `anthropics/financial-services` repository. Its output is a set of 25 to 35 financial charts for the research report. Twenty-five of them are required. On top of that fixed set, the workflow allows anywhere from 0 to 10 optional charts, which it recommends adding for greater visual density and storytelling.